A genealogy research helper on Claude Opus 5.5 retries declined requests itself. Before resending, its code tidies the conversation by deleting old reasoning, keeps every other field, and picks whichever model is handy. The developer now wants those retries to redeem fallback credit, which means sending a credit token with the retry.

The tidy-up conflicts with three rules on Claude Platform. First, the target must be a permitted fallback model of the model originally requested, which for Claude Opus 5.5 means `claude-opus-5` or `claude-opus-4-8`. Second, the `fallbacks` field must be removed when a credit token is sent. Third, earlier `thinking` and `redacted_thinking` blocks go back unchanged, because removing them fails the match against the refused request.

Any other edit is limited to what the credit's fields-that-must-match rules allow.